**Q: I believe the Superhuman Mail plugin has tools for tidying the inbox too, like marking spam and unsubscribing. Have I got that right?**

You have. The Superhuman Mail plugin, listed in the Claude marketplace, includes both `mark_spam` and `unsubscribe` among its 24 tools. Its tools for managing the inbox and accounts include these six:

- `update_thread`
- `trash_thread`
- `mark_spam`
- `unsubscribe`
- `update_personalization`
- `list_accounts`

Two of them, `update_thread` and `trash_thread`, are named for email threads. The `list_accounts` tool sits alongside the listing's statement that users can manage multiple Gmail and Outlook accounts from Claude. The listing supplies the names of these tools without describing their inputs.